**Quick curl command to list a Workspace's members?**

*Just want a one-off check from my terminal against the Claude API. Also, how do I pass my key?*

Set two environment variables, `WORKSPACE_ID` for the Workspace's ID and `ANTHROPIC_API_KEY` for your API key, then call the List Workspace Members endpoint:

```bash
curl https://api.anthropic.com/v1/organizations/workspaces/$WORKSPACE_ID/members \
    -H 'anthropic-version: 2026-10-21' \
    -H "Authorization: Bearer $ANTHROPIC_API_KEY"
```

This command sends the key as a bearer token in the `Authorization` header. Keep the double quotes around that header so the shell expands the variable. The other header sets `anthropic-version` to `2026-10-21`. With no `limit` in the URL, the page size is the default of `20` items.